Why did the literature review agent cite the wrong study? A PhD student debugging her Claude-based agent opens its eval report, finds the tool call that fetched a paper's full text, and sees only part of the paper. She suspects that her fetch tool is truncating results and begins rewriting it.

The cut may come from the report instead. In a hillclimb eval report, tool payloads over 24 KB are clipped in the data embedded in `report.html`, and the embed includes a pointer to the trace file. A full-text paper can easily pass that size.

Before changing any code, she should follow the pointer and inspect the payload in the trace file. The clipping described here applies to the `report.html` embed, so a clipped view of a payload over 24 KB does not show that the tool returned incomplete text.